**Two things to get right before closing the dialog**

The person swapping the credential for a law-school tutoring service's admin tool plans to move fast: tick a few permissions, adjust them tomorrow, and come back for the secret once the password vault is open. Neither shortcut works for an Enterprise Admin API key, the credential that manages a Claude Enterprise organization.

First, scopes are fixed at creation. A scope is a permission on the key, and none can be added later. List every scope the tool needs before clicking **Create key** in the **Keys** section of claude.ai's API settings page.

Second, the full secret is shown only once. It starts with `sk-ant-api01-`, and it belongs in your secrets manager right away.

Creating the key takes the primary owner or organization owner role. A primary owner can select any scope, while an organization owner can select only Compliance API scopes, and only for their own organization.